Beta features of the Claude API exist so that developers can try new functionality and give early feedback. The Anthropic Python SDK reaches most of them through the client's `beta` property. Each feature has a beta header, a string that enables it, and you add that string to the `betas` list when you create the message. Here the header is the one for context editing:

```python
from anthropic import Anthropic

client = Anthropic()

response = client.beta.messages.create(
    model="claude-opus-5-6",
    max_tokens=1024,
    messages=[{"role": "user", "content": "Name three uses for a paper clip."}],
    betas=["context-management-2025-06-27"],
)
```